Two engineers on a help desk product disagree at the whiteboard about whether consent, onboarding, or account lookup comes first when someone joins through their Claude connector.

The beta flow for signing up with Claude sets the sequence. For each of Claude's requests, which ask the authorization server for access to the person's account, the server works in this order:

1. Save Claude's request.
2. Choose what happens first, based on login status and `idp_hint=claude`.
3. Send its own sign-in request to `auth.claude.com`.
4. Sign the person in.
5. Show sign-up steps for a new account, if the product has any.
6. Always show the permission screen, with its protections in place.
7. Complete Claude's request by redirecting with an authorization code.

Lookup therefore precedes onboarding, and consent follows both. Signing in with Claude is a Beta Service, and its behavior can change.